**Parallel tool calling without extra instructions**

No special prompt is needed for parallel tool calling on Claude's latest models. The term means issuing several tool calls at the same moment when none of them needs another's result. During research, these models fire off multiple speculative searches together. When gathering context, they read several files at once so that context builds faster. The success rate at parallel calling is already high without prompting, and a prompt can still push the behavior up or tone it down.